**How a model reaches `SKILL.md` content**

`SKILL.md` is the file that holds a skill's instructions in Agent Skills, and an agent has more than one way to get it to the model. If the model has file-reading capabilities, it can read `SKILL.md` files directly. If it does not, the agent's developer has two alternatives: provide a dedicated tool, or inject the skill content into the prompt programmatically.